**The person returns, but the pending request has vanished**

Midway through connecting your Claude connector, a user lands back on your server and Claude's authorization request is no longer there. Ask two questions. Does your server reset the session when someone logs in? If so, carry the request into the new session. How is the session cookie configured? A value of `SameSite=Strict` should become `SameSite=Lax`. Both fixes belong to the beta feature sign-up from your connector.